Opus and Sonnet models on the Claude API switch to keeping previous turns' thinking blocks at different version numbers. For Opus, keeping is the default on Claude Opus 4.5 and later; for Sonnet, on Claude Sonnet 4.6 and later. With earlier models in either family, the API automatically strips thinking blocks from previous assistant turns when they are passed back in the conversation history.